# Lecture notes: from class to schema and back in the Claude Java SDK

With structured outputs, the Claude Java SDK uses a Java class in two directions. On the way out, the class is the origin of a JSON schema. On the way back, it is the target into which the JSON response is deserialized. Each direction has its own rules.

**Outbound: generics survive on fields.** Java records generic type information for fields in a class's metadata, while type erasure (the loss of type parameters) applies in other scopes. A class `BookList` whose `books` field has type `List<Book>` can therefore be turned into a schema. A local variable of type `List<Book>` cannot produce a valid one, even though the type reads the same.

**Inbound: Jackson must be able to construct the class.** Deserialization is done by the Jackson Databind library, `com.fasterxml.jackson.databind`. Jackson cannot instantiate a non-static inner class, which leaves two valid declarations: a top-level class or a `static` nested class.

**Inbound: streams are collected first.** Structured outputs work with streaming, but the response arrives spread across stream events, and deserialization has to wait for the whole of it. `MessageAccumulator` gathers the JSON strings. Calling `MessageAccumulator.message(Class<T>)` afterwards converts the accumulated `Message` into a `StructuredMessage`, which deserializes the JSON into the class automatically.

**Inbound: a failure quotes the response.** When conversion from JSON to a class instance fails, the error message includes the JSON response. This makes diagnosis easier, and it also means the message holds whatever the response held. If a response might contain sensitive information, avoid logging it directly, or redact the sensitive details from the error message.